Limiting the facts that enter a session, redacting more, or keeping a whole case type away from the plugin are three extra safeguards a law school clinic may need. The risks behind them are exposure to an adversary, subpoenas, and the safety of survivors. Anthropic's `legal-clinic` plugin associates these heightened expectations with domestic violence, family, immigration, criminal defense and some civil rights matters. Its `cold-start-interview` skill, in the anthropics/claude-for-legal repository, has the clinic check each practice area against them under the precondition named "Practice-area heightened-confidentiality considerations."